**Q: If someone changes an admin setting in Claude for Government, is there a record of it? And what checks apply to Anthropic's own staff?**

There is a record. In Claude for Government, Anthropic's platform for federal and state agencies, administrative actions are recorded in an audit log, and organization administrators can review that log. On Anthropic's side, the company says sensitive operations require two-person approval, so one individual acting alone cannot authorize them. Anthropic groups both measures under the heading "Oversight by design." The audit log gives the agency's administrators a view of administrative activity, and the two-person rule governs sensitive operations carried out by Anthropic.